**Q: Checking my understanding: in Anthropic's clinical-trial-protocol skill, exploratory objectives aren't powered and have to be flagged that way?**

Correct. The skill, in the anthropics/healthcare repository, tells Claude to label such objectives clearly as exploratory, meaning hypothesis-generating and not powered. Its examples are mechanistic biomarkers, sub-group analyses and correlative studies, and these rows appear only if applicable.

Secondary objectives follow different instructions. For each secondary objective and endpoint pair, Claude states the objective clearly, defines the endpoint with its timing, and justifies the choice. Safety, additional efficacy measures, quality of life and biomarkers are the examples given, so biomarkers appear among the secondary examples while mechanistic biomarkers appear among the exploratory ones.